**We have a long list of Claude Tag connectors. How do I locate a federated one and tell what kind it is?**

Use the search on the **Claude's connectors** tab, which is under **Claude's access** at `claude.ai/admin-settings/claude-tag`. It finds a federated connection by name or by host, so knowing just the host is enough if you've forgotten the name.

To see the kind, look at the connector's **Access from** table. The connection has a row there, and the **Credential** column shows its type. Claude Tag's federated agent access has four connection types: gateway, AWS role, Google Cloud identity, and authorization server.